`bash -c 'curl …'` was the test command behind a wrong entry in an earlier version of ISSUES.md, from Anthropic's claude-quickstarts openshell-policy project. That version said NVIDIA OpenShell 0.1.2 had resolved the behavior in which binary rules extend to child processes, so that a process can use a rule's endpoints when an ancestor is listed. The test was at fault. Given a lone command, `bash -c` execs it instead of forking, which left the curl it ran with no bash ancestor.